**Blind spots of Only selected roles**

*My manager wants a list of what our AI security server won't see if we leave Inference hooks narrowed long term.*

With **Inspect** set to **Only selected roles** in Claude Enterprise Inference hooks, inspection reaches only members who are set to **Custom roles** and hold a selected role. Three gaps follow:

- Requests that have no member behind them aren't inspected. Examples are requests made with API keys and Claude Tag conversations in Slack.
- Broad roles get no special treatment. A custom role whose **Capability access** is **All capabilities** or **All generally available** counts only when you select it.
- Coverage can fall to nothing. If no member set to **Custom roles** is assigned a selected role, no member is inspected.